After her fintech startup switched monitoring vendors, Grace suspects that their Anthropic organization still has an old target configured for its telemetry. She wants to see what is set up and then remove the stale entry.

In the Anthropic Python SDK, both steps go through the beta resource `client.beta.organization.telemetry_destinations`. `list(**params)` calls GET /v1/organizations/telemetry_destinations and returns a `SyncPageCursor[BetaTelemetryDestination]`, a page of telemetry destinations. Once Grace knows the ID of the obsolete one, `delete(destination_id)` calls DELETE /v1/organizations/telemetry_destinations/{destination_id}. Its return type is `BetaDeletedTelemetryDestination`, a different class from the items in the list.

```python
# client is an Anthropic Python SDK client
page = client.beta.organization.telemetry_destinations.list()
deleted = client.beta.organization.telemetry_destinations.delete(destination_id)
```